**What `continuousAccessEvaluation: enabled` does**

With `continuousAccessEvaluation` set to `enabled` (the default) on the Microsoft 365 entry of `managedMcpServers`, Claude Desktop's bundled connector requests Microsoft Graph tokens capable of Continuous Access Evaluation. This behavior dates from v1.49585.0 (2026-09-08). The tokens live up to about 28 hours, yet they are cut off within minutes when an administrator revokes sessions or disables the account. A further cutoff holds only where the tenant enforces a location or compliant-network Conditional Access policy: using the token from outside that network ends it too.